Rahul, a property manager, plans to have Claude send rent reminders to tenants on his behalf and tidy the folder that holds their leases. He's tempted to start the job and go to lunch, as he does with research requests.

This job deserves his attention. In the unified Claude experience, which combines chat and Claude Cowork, work with real consequences, such as sending messages for you or changing important files, is work to watch while it runs, with a review of what Claude does.

Staying present gives him options. He can stop Claude while it works, or redirect it if a reminder is headed to the wrong tenant. He can also change **Permission mode**, the setting for when Claude asks before acting, at any time. On web or desktop, that means clicking **Manual** or **Auto** at the bottom of the message box.